**Restricting the iOS Simulator pane and remote HTML scripts in the desktop app**

HTML files that developers open during SSH and WSL sessions in the Claude Code desktop app can have their scripts turned off; the setting for that is `disableRemotePreviewScripts`. Blocking Claude's tools in the desktop app's iOS Simulator pane takes a different key, `disableMobileSimulatorTools`. An organization places either one in its managed settings, since neither is allowed in user, project, or local settings files.